The sales channel at Kofi's software company no longer needs Claude to reach a tool that engineering still uses. He wants to pull that access from one place without wiping what Claude has learned there.

In Claude Tag, which runs Claude in Slack, that access comes through a bundle, which holds credentials and belongs to the organization. An Owner or Claude Tag admin has two options. Removing a place from the bundle's **Where it applies** list removes that binding. Deleting the bundle deletes its credentials everywhere it applied.

Since engineering still depends on the bundle, Kofi removes the sales channel from **Where it applies** and keeps the bundle. With either action, memory, routines (scheduled and run-once tasks), and session transcripts are unaffected, and Claude keeps responding without that access.